**Q: I do legal research and I'm new to Claude's marketplace. Is there anything there that lets Claude work with court records?**

Yes, the Claude marketplace has a listing called CourtListener, summarized as "Legal research across millions of court records." It connects Claude to CourtListener, which is the legal research platform of the Free Law Project. Once the plugin is added to Claude, the platform's U.S. court material becomes available for tasks such as searching case law, retrieving case metadata and checking citations. Free Law Project, a 501(c)(3) nonprofit, builds and operates the plugin.